**Q: If I give Claude a task that uses my desktop apps and go to lunch, will it finish? Can I shut the computer down?**

You can go to lunch, but leave the machine running. With computer use, the beta feature (Pro, Max, and Ultra plans) that lets Claude operate your apps in Claude Cowork and Claude Code, Claude keeps working while you step away. Your computer has to be on and awake, and the Claude Desktop app has to stay open. Whether the task finishes correctly depends partly on its complexity: computer use handles many tasks well but may struggle with complex multi-step workflows, which sometimes need a second try. Anthropic also recommends monitoring Claude's work, especially early on.